**Audio Library tag (Zoom Phone API)**

The Audio Library tag of the Zoom Phone API has 6 operations in the Zoom plugin's Phone reference. Listing and creation happen under a user: GET lists audio items, `AddAnAudio` adds an audio item for text-to-speech conversion, and the batch operation `AddAudioItem` adds audio items. Reading, updating and deleting one item use its `audioId`.

```
GET    /phone/users/{userId}/audios
POST   /phone/users/{userId}/audios        AddAnAudio
POST   /phone/users/{userId}/audios/batch  AddAudioItem
GET    /phone/audios/{audioId}
PATCH  /phone/audios/{audioId}
DELETE /phone/audios/{audioId}
```